**Q: Claude Code `/status` says `Enterprise managed settings (plist)`. What does the bit in parentheses mean, and what else can appear?**

It names the managed source Claude Code selected, shown on the `Setting sources` line whenever one is in effect. Yours, `(plist)`, is an MDM or OS policy, as is `(HKLM)`. Other values include:

- `(remote)`: server-managed settings from claude.ai or a gateway
- `(file)`: `managed-settings.json`
- `(drop-ins)`: the drop-in directory
- `(file + drop-ins)`: both of those
- `(HKCU)`: the registry fallback that the user can write to
- `(parent process)`: an embedding host, meaning an application that launched Claude Code, supplied the settings
- `(helper)`: a `policyHelper` executable configured by the selected MDM or file source